**Reacting when a particular file changes on disk in Claude Code**

Sometimes the trigger you want is the file itself and not the tool that touched it: a command should run when `.env` changes, whatever did the writing. A tool matcher such as `Edit|Write` cannot express that, because it only sees calls to those two tools. Claude Code handles this case with the `FileChanged` hook event, where you list the literal filenames in the matcher, for example `.envrc|.env`.